`history`, `previous_id`, `replayed` and `threaded` are the four variables that the Python pattern keeps when it manages a message thread without the SDK helper. A message thread (beta, Messages API, `message-threads-2026-08-12`) is a conversation that the server stores briefly. `history` is your own copy of the whole conversation. `previous_id` is the last response id. `replayed` says whether the last reply came from a replay, meaning a full resend in a new thread. `threaded` turns `False` once the conversation can't use a thread.

```python
from anthropic.types.beta import BetaMessageParam

history: list[BetaMessageParam] = []
previous_id: str | None = None
replayed = False
threaded = True
```